**Creating a scheduled deployment without an SDK?**

*Shell scripts only. Which URL and headers create a Claude Managed Agents deployment, the thing that runs an agent on cron?*

Send a JSON body to `https://api.anthropic.com/v1/deployments` with four headers: your API key, the API version, the beta header and the content type.

```bash
curl -fsSL https://api.anthropic.com/v1/deployments \
  -H "x-api-key: $ANTHROPIC_API_KEY" \
  -H "anthropic-version: 2026-10-21" \
  -H "anthropic-beta: managed-agents-2026-04-01" \
  -H "content-type: application/json" \
  -d @- <<EOF
{
  "name": "Weekly compliance scan",
  "agent": "$AGENT_ID",
  "environment_id": "$ENVIRONMENT_ID",
  "async_tools": {"type": "enabled"},
  "initial_events": [
    {"type": "user.message", "content": [{"type": "text", "text": "Run the weekly compliance scan."}]}
  ],
  "schedule": {
    "type": "cron",
    "expression": "0 20 * * 5",
    "timezone": "America/New_York"
  }
}
EOF
```

No SDK is adding the beta header for you here, so keep the `anthropic-beta` line in the script. The `agent` and `environment_id` fields take the same shapes as in session creation.